Generic advice helps less than specific column names and values, so Claude is asked to make a generated company data analysis skill specific. Claude is also asked for real examples, meaning sample queries written with the actual names of tables and columns. Both requests come from the Customization Notes of `skill-template.md`, which the data-context-extractor skill in Anthropic's data plugin keeps in the anthropics/knowledge-work-plugins repository on GitHub.